**Adding web search to a feature built on Apple's model**

*My app already uses Apple's on-device model. One feature now needs web search and much longer inputs. Does moving it to Claude mean a rewrite?*

No. With Claude for Foundation Models, a beta Swift package for iOS, macOS, visionOS and watchOS 27, Claude runs behind the same `LanguageModelSession` API, so switching means changing the `model:` argument:

```swift
let model = ClaudeLanguageModel(name: .sonnet5, auth: .appAttest(clientID: "clid_..."))
let session = LanguageModelSession(model: model)
```

Your feature fits the case for escalating: larger context, frontier reasoning, or server-side tools like web search and code execution, which you configure with the initializer's `serverTools` parameter. Lightweight tasks can stay on Apple's model, which is sized for them and is fast, private and usable offline. Your app picks the model per session.